`.Aggregate()` in the Claude API C# SDK is called on the stream that `client.Messages.CreateStreaming` returns, and awaiting it gives the final `Message`. It fits the case where the code has no per-event handling and only wants the finished content, tool inputs, stop reason and usage. In the example, `parameters` is a `MessageCreateParams` object.

```csharp
Message message = await client.Messages.CreateStreaming(parameters).Aggregate();
```